Two weeks ago Priya switched off her team's code formatting add-on in Claude Code while debugging a noisy diff. She now wants it back, but she can't remember which settings file she changed, and she is tempted to reinstall it from scratch.

Reinstalling isn't necessary, because a disabled Claude Code plugin is still installed. The shell command `claude plugin enable <plugin> [options]` turns it on again. Priya runs it from her shell, outside a Claude Code session:

```bash
claude plugin enable formatter
```

With no `--scope` flag, the command re-enables the plugin wherever it is declared and names the scope it detected. The result reads `Successfully enabled plugin: formatter (scope: project)`, which tells her it wrote to the project's settings. In a terminal the success line leaves out the word `Successfully`; the word stays when stdout or stderr isn't a terminal.